A developer at a bike-rental startup is testing her Access Transparency log checker. The signed snapshot she stored covers zero entries, and when her code sends that zero to ask for proof of growth, the Compliance API answers `400`.

The request is unnecessary. In the transparency log (beta, for eligible customers with Access Transparency), a consistency proof shows that the latest checkpoint, a signed commitment to all entries so far, extends an earlier one. Any log extends the empty log, so a held checkpoint with tree size 0 leaves nothing to prove. The `from` parameter of `GET /v1/compliance/transparency_log/consistency` also has a minimum of 1.

Her checker needs one branch: when the stored tree size is 0, it skips the consistency call and adopts the latest checkpoint directly.